**Field guide: event types on a Claude Managed Agents stream (PHP SDK)**

Every event read from a Claude Managed Agents session stream, which the PHP SDK's beta API opens with `$client->beta->sessions->events->streamStream()`, has a `$event->type`. The table lists the types that a basic loop handles and the property to read on each.

| `$event->type` | What to read | What the loop does |
|---|---|---|
| `agent.message` | `$event->content`, an array of blocks | Prints `$block->text` where `$block->type === 'text'` |
| `agent.tool_use` | `$event->name`, `$event->evaluatedPermission` | Shows the tool's name and checks for a pause |
| `agent.mcp_tool_use` | `$event->evaluatedPermission` | Checks for a pause |
| `session.error` | `$event->error?->message ?? 'unknown'` | Reports the message |
| `session.status_idle` | `$event->stopReason->type` | Exits unless the value is `requires_action` |
| `session.status_terminated` | Nothing further | Always exits |

The text of a reply is found one level down, inside the content blocks, so each block's type is tested before printing. For errors, the null-safe operator and the `'unknown'` fallback keep the loop from failing when no message can be read.

Both tool events can signal a pause. When `evaluatedPermission` equals `'ask'`, the call is held until the client decides. Two permission policies lead there: `always_ask`, and `auto` in the case where it reaches no determination.

```php
$paused = in_array($event->type, ['agent.tool_use', 'agent.mcp_tool_use'], true)
    && $event->evaluatedPermission === 'ask';
```

Only the last two rows can end the loop. A `session.error` event is printed, and it is not one of the loop's two exit conditions.